**Q: I added a short debounce so that my client sees all of the agent's tool calls before replying to any. Harmless optimization? This is Claude Managed Agents with async tools.**

Remove it. The server can hold back a call until you have answered others, so the full set you are waiting for may not appear while your replies are pending. Handle each call as its event arrives.

The other rules are loose. For a session created with async tools, you can reply while the status is `running`, with no idle needed. Order is free as well: if the third call finishes before the first, send its result first. Each reply names its call by ID, such as `custom_tool_use_id` in a `user.custom_tool_result` event.